**Q: Where's the lab manual for states like Utah or Oregon?**

Neither has a separate one. According to the `STATES.md` Medicaid policy checklist in the fraud-detection skill of Anthropic's anthropics/healthcare repository, many state programs lack a standalone laboratory document. Utah, Montana, Vermont and the District of Columbia have no standalone Lab manual, New Mexico has no standalone Lab rule, and Nebraska has no standalone Lab chapter. For two states the checklist says where lab policy sits instead. South Carolina covers it inside the Physicians manual. Oregon, whose policy is a set of OAR Chapter 410 divisions rather than a provider manual, covers it inside Division 130, Medical-Surgical.